**Reading exercise: what three log entries prove**

These illustrative entries come from an app using linked billing in Claude Platform OAuth (beta), which connects a customer's Claude organization to one of the app's user profiles. Each records the `error` and `error_description` of a failed attempt.

```text
A  access_denied                the user declined the request
B  access_denied                the request cannot be approved for this organization
C  user_profile_already_linked  This user profile already has an active connection...
```

**Entry A proves little.** The same text covers four situations: a click on **Cancel**, an approval page with no organization to offer, a **Who can link** setting that blocks linking, and a person who isn't a test user of an app that isn't live. Counting A as a refusal by the customer would be a guess. The developer starts with the app's own **Who can link** and **Test users** settings. If those are fine, the person is told that linking didn't complete and is asked to check the Claude account they signed in with and their role in the organization they want to link. The retry uses a new pushed authorization request.

**Entry B is specific.** The organization the person selected can't approve this app, and they should select another.

**Entry C identifies a side only.** It says the profile that was sent is already connected to another organization. Text starting `This organization already has an active connection` would instead mean the organization is connected through another of the app's profiles. The error never names the profile that holds the connection, and Anthropic doesn't show which organization a profile is linked to, so the customer has to supply the rest.